One error response may hide other restrictions. Take a Claude organization with zero data retention that also uses a customer-managed encryption key (CMEK): its Bundle changes through the Claude Tag API, a beta for Claude Enterprise organizations only, get the response for the restricted compliance configuration. That restriction is checked ahead of CMEK use, CMEK approval, non-US data storage, and cloud sessions not being enabled, and the first match alone determines the answer. To learn everything it may change, the organization asks its Anthropic account team.